**Do I need to diff my agent config locally before pushing it, so that I don't pile up identical versions in Claude Managed Agents?**

Not for that reason. A `POST /v1/agents/{id}` update creates a new version only when it changes the agent. When the request changes nothing, the version number does not increment and the response returns the current version. If the agent is at version 7 and you resend the system prompt it already has, the response still shows `version` 7.

One exception concerns the optional `version` field in the update request. If you supply a `version` that doesn't match the agent's current one, the request fails with a 409 even though the values you sent equal the stored ones.